**The redocly-authoring skill (Redocly plugin for Claude)**

`redocly-authoring` is the skill in the Redocly plugin, listed in the Claude marketplace, that is used when writing or changing content in a Redocly project. Its scope includes adding, moving or renaming pages and choosing file names and URLs. It also extends to links and images, page titles and front matter, and Markdoc tags.